**Making a Claude Code session reachable from claude.ai**

Remote Control is the feature through which a Claude Code session becomes available from claude.ai, and it needs a claude.ai subscription. To turn it on for the session you are in, type `/remote-control` or `/rc`. A signed-out user who tries either form sees a notice about the subscription requirement, together with instructions for signing in.